**Troubleshooting multiagent sessions in Claude Managed Agents**

These entries cover sessions under the `managed-agents-2026-04-01` beta header in which a coordinator agent delegates to child agents, each on its own thread. Field names are shown as the Python SDK exposes them.

*The stream connects, but text arrives only in finished messages.* You asked for `event_deltas`, the parameter that turns on live text previews, and received buffered events only. The parameter was stripped without an error. That behavior is the signature of a beta header that doesn't carry the feature.

*A child's thread stream returns 404.* Check the URL first: it ends in `/threads/{thread_id}/stream`, and `/threads/{thread_id}/events/stream` is wrong. If the path is right, check that the request sends the managed-agents beta header, since thread endpoints are gated behind it.

*The loop never finishes.* It is probably waiting for `end_turn` alone. A session can go idle because it needs a tool confirmation or has run out of retries. Exit on every `session.status_idle` and report `ev.stop_reason.type` whenever it differs from `end_turn`.

*Each subagent tool call prints twice.* A child's `agent.tool_use` events are cross-posted to the session-level stream with `session_thread_id` set. When a separate watcher reads the child's thread, filter the main loop with `ev.type == "agent.tool_use" and not ev.session_thread_id`.

*A subagent ignores its new system prompt.* The coordinator's `multiagent` roster fixed each child's version when the coordinator was created, so existing coordinators still delegate to the old version. Update the coordinator, changing `multiagent` or any other field, and the roster resolves to the latest child versions.